While tidying a shared HTTP client, a backend developer at a Claude Enterprise publisher finds a beta header on the call that reads who a company add-on is meant for. She wants to know whether she can delete it.

She can, provided a version header is present. On List Plugin Installation Settings in the Claude API's Plugins API, the header `anthropic-beta: ce-plugins-2026-09-01` is accepted but optional. A request that omits it has to send `anthropic-version`. This call works without the beta header:

```bash
curl https://api.anthropic.com/v1/organizations/plugins/$PLUGIN_ID/installation_settings \
    -H 'anthropic-version: 2026-10-21' \
    -H "Authorization: Bearer $ANTHROPIC_API_KEY"
```

Leaving the beta header in place is also fine. The combination to avoid is a request that carries neither `anthropic-beta: ce-plugins-2026-09-01` nor `anthropic-version`.